Counting thinking blocks in a Claude API conversation may give a different number than counting assistant turns. With interleaved thinking, several thinking blocks can appear inside one turn, and tool use can likewise put several content blocks there. A developer should keep that structure in mind when reasoning about which earlier thinking is kept or cleared by `clear_thinking_20251015`, the thinking block clearing strategy in context editing (beta).